**Design note: how the two C# weather tools shape their results**

The C# weather server in the Model Context Protocol (MCP) "Build an MCP server" tutorial (docs version 2026-07-28) has two tool methods, `GetAlerts` and `GetForecast`. A tool is a function that an LLM calls with user approval. Both methods query the National Weather Service API and return `Task<string>`, so each one turns JSON into plain text. They differ in the details.

| | `GetAlerts` | `GetForecast` |
|---|---|---|
| Requests | One, to `/alerts/active/area/` plus the state code | Two: `/points/{latitude},{longitude}`, then the URL it supplies |
| Array read | `features` | `properties.periods` |
| Separator | `"\n--\n"` | `"\n---\n"` |

*Missing data is handled in two ways.* When `features` has no entries, `GetAlerts` answers with the text "No active alerts for this state." `GetForecast` depends on the address in `properties.forecast` of its first response, and it throws an exception if that URL is not provided.

*Alert blocks are fully labeled.* From an alert's `properties` object, `event` becomes the Event line, `areaDesc` the Area line, `severity` the Severity line, `description` the Description line and `instruction` the Instruction line.

*Forecast blocks open with an unlabeled line.* A period starts with its `name`. The Temperature line shows `temperature`, taken with `GetInt32()` and suffixed °F. The Wind line combines `windSpeed` and `windDirection`, and the Forecast line carries `detailedForecast`.

The separators are easy to confuse: two hyphens divide alerts, and three hyphens divide forecast periods.